**I'm writing the IAM policy for Claude Code on Amazon Bedrock. I assumed only `bedrock:` actions were involved. Is anything else needed?**

Yes. Besides the statement for the Bedrock actions, the IAM policy for Claude Code contains a second statement, with the Sid `AllowMarketplaceSubscription`, for two AWS Marketplace actions:

```json
{
  "Sid": "AllowMarketplaceSubscription",
  "Effect": "Allow",
  "Action": [
    "aws-marketplace:ViewSubscriptions",
    "aws-marketplace:Subscribe"
  ],
  "Resource": "*",
  "Condition": {
    "StringEquals": {
      "aws:CalledViaLast": "bedrock.amazonaws.com"
    }
  }
}
```

The `Resource` is `"*"`, but a condition narrows the grant: `aws-marketplace:ViewSubscriptions` and `aws-marketplace:Subscribe` are allowed only when `aws:CalledViaLast` equals `bedrock.amazonaws.com`. Keep that condition when you copy the statement into your own policy.